**An elevation profile stranded in a temp folder**

A cycling route planner's logs show Claude saving `/tmp/elevation.png`, yet the rider's app received nothing to download. The developer assumes the picture is lost.

It survives. The Claude API's code execution tool returns only files placed at the top level of `$OUTPUT_DIR`, the directory given to each shell command. Anything written elsewhere stays in the container, so a follow-up request can reuse that container and ask for a copy. In the Python SDK, with `earlier` as the first response:

```python
followup = client.messages.create(
    model="claude-opus-5-6",
    max_tokens=4096,
    container=earlier.container.id,
    messages=[{"role": "user", "content": "Copy /tmp/elevation.png into $OUTPUT_DIR and list that directory in the same command"}],
    tools=[{"type": "code_execution_20250825", "name": "code_execution"}],
)
```

The new result's `content` list carries the `file_id` for a Files API download. An expired container can't be reused and returns an error.